**Agent file frontmatter with a `skills` field**

YAML frontmatter at the top of an agent markdown file configures a Claude Code custom subagent, and its `skills` field lists the skills to preload:

```yaml
---
name: frontend-security-accessibility-reviewer
description: "Use this agent when you need to review frontend code for accessibility..."
tools: Bash, Glob, Grep, Read, WebFetch, WebSearch, Skill
model: sonnet
color: blue
skills: accessibility-audit, performance-check
---
```

When a task is delegated to this subagent, it has both `accessibility-audit` and `performance-check` loaded and applies them to every review. The `skills` field isn't limited to new subagents; it can be added to an existing agent's markdown file too.